An item master legitimately contains parts that are not currently running, so a part found only in the ERP is usually no cause for concern. The same holds for a maintenance-system (CMMS) machine absent from production records and a supplier without purchase orders in the window. If the key is well-formed, normalization finds no partner and the gap fits the record's type and dates, the row is reported calmly with no fix, provided no other dataset contradicts it. Claude for Manufacturing's `data-consolidate` skill calls this Class 6, genuine one-sided record.